Priya heads the finance department at a company on a Claude Enterprise plan. She wants to see what her analysts get done with Claude, but she holds no admin role and has been asking IT for spending summaries by email.

Claude smart reports fit this need. They analyze how a team uses Claude and what that work costs at list price. They are off by default, and once an Owner or Primary Owner turns them on, Primary Owners, Owners, Admins, and custom roles with analytics view access can create and view reports.

Priya doesn't have to become an admin. She can be made a delegate with scoped access, which lets her create and view reports limited to the groups, departments, or cost centers assigned to her. A Primary Owner, an Owner, or a custom role with both Analytics and Identity & Access permissions can delegate that access.